**Claude Code install command?**

It takes one npm command, as given in Anthropic's October 28, 2025 article "Fix software bugs faster with Claude":

```
npm install -g @anthropic-ai/claude-code
```

After that, the article has you launch the tool from inside your project:

```
claude
```

Claude Code is Anthropic's command line tool for agentic coding. According to the same article, the npm installation is one of two requirements, and you also need either the Claude API or a Claude subscription to use it.